`/v1/organizations/invites` is the Claude Admin API path for invitations, used by Claude Enterprise (claude.ai) and Claude Console organizations alike. `POST /v1/organizations/invites` invites a person to the organization. `GET /v1/organizations/invites` and `GET /v1/organizations/invites/{invite_id}` let you track invitation status. `DELETE /v1/organizations/invites/{invite_id}` withdraws an invite before it is accepted.